A nightly backup job for a travel-planning assistant pages through a Claude Managed Agents memory store and saves its page cursor so that it can resume after a restart. The developer adds the `agent-memory-2026-07-22` beta header mid-run and expects to continue from the saved position.

That won't work. On `GET /v1/memory_stores/{memory_store_id}/memories`, a cursor issued without the `agent-memory-2026-07-22` header isn't valid on a request that includes it. The job should discard its stored cursor and begin again at the first page when it adopts the header.

Staying on the older header doesn't preserve the former listing rules either. From July 22, 2026, `managed-agents-2026-04-01` takes on the same list behavior: a stable server-defined order, `depth` limited to `0`, `1`, or omission, and a `path_prefix` that ends with `/` and matches whole path segments.